An astronomy club's image-cataloging app lets Claude run code in a sandbox using `code_execution_20250522`. Members now want shell commands and file handling, and the maintainer is weighing how far to upgrade.

The code execution tool is a server tool on the Claude API, and each version adds something specific. `code_execution_20250522` is legacy and supports only Python. `code_execution_20250825` adds Bash and file operations, which covers the members' request.

The two later versions are keyed to capabilities. `code_execution_20260120` adds programmatic tool calling from within the sandbox, which matters if sandboxed code should call the app's tools. `code_execution_20260521` discloses the per-cell time limit in the tool description. For these, new and old versions are both current, so the maintainer picks by need. The three non-legacy versions need no beta header, and supported models vary by version.